A pricing manager at a grocery chain worries that someone typing "yes, go ahead" in chat could push a price change live. For a merchant agent, whose writes are staged changes, `/scaffold-commerce-agent` (commerce-builder Claude Code plugin, repository anthropics/commerce-agents) asks two things. One is the approval surface: a portal button, a console prompt, a review queue, or none yet. It becomes `MerchantAgentConfig.approval_surface`, and the default is none yet, pending.

The other is who enforces approval. With `require_host_approval=True`, the default, `apply_change` succeeds only for a change that the surface marked approved, whatever is typed in chat. That setting answers her worry. With `False`, a per-change approval in chat is the approval and only the model enforces it, so the command says to choose it after running the evals on the model you ship. Claude is told to state both options and let the user choose.